**Getting the EFS eligibility list when you're on Google Cloud or AWS**

*We offer Enterprise Frontier Safeguards through Claude Models on Google Cloud (Anthropic managed), and customer onboarding calls for the eligibility list. How do we get hold of it on this platform?*

You have two routes. One is to download the eligibility list with the API from a Claude Platform organization. That organization must meet two conditions: it's approved to offer Enterprise Frontier Safeguards (EFS), and it has accepted the EFS terms. The other route is your Anthropic account team, which can send you the file. If you have no Claude Platform organization that satisfies both conditions, ask the team. These two options also apply to companies offering EFS on Claude Platform on AWS.